Who decides depends on the question being asked. A new member is approved by WG Member sponsors, and an in-scope technical design needs the consensus of the group. Scheduling meetings, ranking proposals, and triaging or closing an in-scope SEP (a Model Context Protocol specification proposal) are left to the WG Leads alone, provided they document their rationale for SEP decisions. These decision rights govern the MCP Server Card Working Group.